Amara, who formats reports for a research boutique, receives an analyst's list of share values under different discount and long-run growth assumptions and must decide how to present it. The initiating-coverage skill's report template in Anthropic's anthropics/financial-services GitHub repository marks this as a critical format. The DCF (discounted cash flow) sensitivity analysis, in dollars per share, must be a two-way heat map table of WACC (weighted average cost of capital) against terminal growth rate. It is color coded green for higher values, yellow for mid values and red for lower values, with a source line. The template's example runs WACC from 8.0% to 12.0% down the rows and terminal growth from 2.0% to 4.0% across the columns:

```
                        Terminal Growth Rate
WACC        2.0%      2.5%      3.0%      3.5%      4.0%
8.0%        $52       $55       $58       $62       $66
9.0%        $48       $51       $54       $57       $61
10.0%       $45       $47       $50       $53       $56
11.0%       $42       $44       $47       $49       $52
12.0%       $39       $41       $44       $46       $49

Color coding: Green (higher values) → Yellow (mid) → Red (lower values)
Source: [Firm Name] estimates.
```